`PerfField` is the element type of the optional `perf_fields` array in a hillclimb/v2 `state.json`, which lists the runtime fields a hillclimb eval report surfaces. It holds an `id` plus an optional `label` and `unit`, all strings:

```ts
{ id: string, label?: string, unit?: string }
```

A state file lacking `perf_fields` gets the renderer's default set of six: `cost_usd`, `in_tokens`, `out_tokens`, `web_searches`, `tool_calls` and `latency_s`.